Before changing his memo-drafting tool, a developer named Arjun wants numbers on how much blank-screen time streaming and visible thinking remove, and whether showing the thinking slows Claude down.

The Claude Cookbook's Latency Optimization guide (November 2, 2026) timed one adjudication memo on the Claude API with adaptive thinking. The screen stayed empty for 64.5 seconds without streaming, 26.3 seconds when streaming with the thinking `display` at its default `"omitted"`, and 4.2 seconds with `display` set to `"summarized"`. The summary put text on screen 22.1 seconds sooner than omitted thinking.

Showing the thinking shouldn't change how long the model takes to answer. First answer text came at 26.3 versus 25.1 seconds and completion at 64.5 versus 58.2 seconds, differences within run-to-run variance. Latency changes with service conditions, so Arjun's own figures may differ.